Move-by-move commentary in a chess training app is generated with the Claude API. The developer has many model and effort combinations to try, eyeballs timings to decide which is faster, and discards weak-looking ones whenever a short trial disappoints.

Both habits are replaced by rule 4 of a measured latency search, which weighs many latency changes on an eval. The rule names, before the first comparison, the test that decides whether two configurations (combinations of model, effort and thinking) differ in seconds. It also sets two things for the quick first pass: the subset of tasks that the pass runs on, and the margin under the quality bar at which a configuration is dropped. An example margin is the quality noise plus a few points, where the noise is the gap between two side-by-side runs of the current setup.